**Q: I assumed I'd have to supply a name, collector headers and a list of workspace IDs before the Claude API would accept a telemetry destination. Is all of that mandatory?**

No. The smallest body for `POST /v1/organizations/telemetry_destinations` has two fields, `endpoint_url` and `workspaces`:

```json
{
  "endpoint_url": "https://gateway.example.com",
  "workspaces": {
    "type": "all"
  }
}
```

`endpoint_url` is the base URL of your collector's OTLP/HTTP endpoint. It must use `https` and a hostname rather than an IP address, and you leave off `/v1/traces` because the API appends that on delivery. With `"type": "all"`, the destination covers every workspace in the organization, including the default workspace, archived workspaces and ones created later; this type doesn't take `workspace_ids`. Both `display_name` and `headers` are optional.